MCP Apps is an extension to the Model Context Protocol (MCP), the open standard for connecting tools to AI applications. It lets any MCP server deliver interactive connectors with a rich user interface inside any AI product that supports it, not just Claude. Anthropic called it a new extension on January 26, 2026, and pointed readers to its announcement, titled "MCP Apps - The First Official MCP Extension."